Michael Dodds, President and Financial Advisor at Dodds Wealth, described his firm's data-entry burden in Anthropic's case study on Nevis, the AI platform for wealth management. "Each of our advisors spends 1-2 hours each day managing data input into our CRM. Then each member of our ops team spends 2-3 hours each day inputting that information into our custodial platform," he said. He added: "Nevis is fixing that. It's a strategic step forward for our growth."